The marketing lead at a yacht-charter company asks whether Claude's screen-control ability can be labeled "deckhand" in the request, to match the rest of the booking bot's tools. The developer goes looking for the field to set.

No such field applies. The computer use tool (`computer_toolset_20260801`) and browser use tool (`browser_toolset_20260801`) are client toolsets: one Messages API `tools` entry that stands for several member tools. The entry takes no `name`, because its dated `type` fixes the member names. New members arrive only with a new dated `type`.

Three fields are optional: `configs`, which adjusts individual members, `cache_control`, which sets a prompt-cache breakpoint, and `allowed_callers`, which accepts only `["direct"]`.

```json
{
  "type": "computer_toolset_20260801",
  "allowed_callers": ["direct"],
  "cache_control": { "type": "ephemeral" }
}
```